`claude_code_self_hosted_runner_session_init_duration_seconds` is the Prometheus histogram of overall session init durations on a Claude Code self-hosted runner, which executes cloud sessions on your hosts. `claude_code_self_hosted_runner_session_init_step_duration_seconds{step}` breaks init time down by step: `connect`, `prepare`, `sources`, `branches` or `launch`. `claude_code_self_hosted_runner_checkout_hook_duration_seconds{result}` times the `checkout` hook by result: `ok`, `failed` or `timeout`. The last two histograms require Claude Code v2.1.345 or later. Self-hosted environments are in public beta on Team and Enterprise plans.